# Memo: what we would gain by verifying our Access Transparency log

**To:** Platform engineering lead
**Re:** Scheduling verification of the transparency log (Claude Platform, beta)

**What it is.** With Access Transparency enabled, Anthropic maintains one log per organization holding `anthropic_access` and `cmek_preserve` events. The log is a Merkle tree, is cryptographically signed, and accepts additions only. We can use it to check, by cryptographic proof, that an event was neither removed nor altered after being committed there.

**What we would have to do.** Anthropic publishes checkpoints, short signed documents that commit to the log's contents. Our job would store the most recent one it verified. On the next run it would check a consistency proof, which shows that the newer checkpoint is the stored one plus appended entries and nothing else. The defense against a rewritten history depends on checkpoints that we retain ourselves, so the storage step is essential.

**What we could say afterwards.** We could state that the history we observed has only grown and that what Anthropic committed is unchanged.

**What we could not say.**

- That every access was recorded. The log does not establish completeness.
- That a recorded event describes its access accurately.
- That we receive more event coverage or earlier delivery. What Access Transparency covers and when events arrive are the same with or without the log.
- That we hold a certification. Anthropic offers the log as information, and it is not designed or certified to meet any security, privacy or regulatory requirement. Whether it fits our obligations is for us to determine.

**Recommendation.** Run the check on a schedule and describe its output as tamper evidence for committed events.